**Previewing a skill in registry-browser**

In the `registry-browser` skill of the Legal Builder Hub plugin (Anthropic's anthropics/claude-for-legal repository), each search match offers a "view full SKILL.md" choice. `SKILL.md` is the file that defines a community skill. When the user picks that choice, the skill tells Claude to fetch the file and show all of it. The user then reads it before deciding whether to install, and the instructions give the aim in two words: "No surprises."